**Browser tools are missing in Claude Code, and `/chrome` shows a status other than Enabled. Is "Reconnect extension" always the answer?**

Not always. In a Claude Code CLI session where Claude lacks its Claude in Chrome browser tools, the fix depends on the `Status` line that `/chrome` displays:

* **Not connected**: select "Reconnect extension" in the `/chrome` menu. If it still doesn't connect, troubleshoot extension detection, starting with whether the extension is installed and enabled in `chrome://extensions`.
* **Not enabled in this session**: select "Reconnect extension", then follow the message that appears under the menu.
* **Turned off in /mcp**: run `/mcp`, select `claude-in-chrome`, then select **Enable**.

The first two statuses are handled from the `/chrome` menu, while the third is fixed in `/mcp`.